Which beta header goes with a request that creates a Claude Managed Agents session and attaches a memory store to it? The deciding factor is the endpoint being called. Attachment happens through a session endpoint, so `agent-memory-2026-07-22`, the header for calls made to memory stores on platforms other than Amazon Bedrock, is the wrong pick. Like every other session call, this one uses `managed-agents-2026-04-01`.